`betas` is an optional List of String argument on the `anthropic_beta_memory_stores` data source in the Anthropic Terraform provider. It supplies values to send in the `anthropic-beta` header. These values are additions: the data source always sends `agent-memory-2026-07-22`, and the provider's own `betas` go out as well, so this argument adds to both.

```hcl
variable "extra_betas" {
  type = list(string)
}

data "anthropic_beta_memory_stores" "example" {
  betas = var.extra_betas
}
```